A crossword-publishing site keeps a counter of how often its puzzle agent stops to ask an editor something, and the total runs higher than the editors' own tally. The same notification is sometimes being counted twice.

Duplicates are expected with Claude Managed Agents webhooks (beta on the Claude API and Claude Platform on AWS, header `managed-agents-2026-04-01`): an endpoint can receive one event more than once. The top-level `event.id` is unique for each event, not for each delivery, and it has the same value as the `webhook-id` header. A repeated ID marks a retry that can be discarded. In a Python handler, with `seen_ids` as your own storage:

```python
if event.id in seen_ids:
    return "", 200
seen_ids.add(event.id)
```

Key on `event.id` and not on `event.data.id`, which identifies the resource, such as the session.